Sessions can vanish from a Claude Enterprise organization's Compliance API results without anyone deleting them individually. One cause is the removal of a scheduled task, which ends the life of every session its runs started. Another is the removal of a project in the new projects experience. A user who deletes it also deletes its conversation and thread sessions, and a deletion made through the Compliance API deletes its remote sessions.